# Anatomy of a middleware in the Anthropic PHP SDK

Middleware is application code that the Anthropic PHP SDK runs around every HTTP request its client sends to the Claude API. A class becomes a middleware by implementing `Anthropic\Middleware`. This one stamps a random trace ID on outgoing requests:

```php
use Anthropic\Middleware;
use Psr\Http\Message\RequestInterface;
use Psr\Http\Message\ResponseInterface;

final class TracingMiddleware implements Middleware
{
    public function handle(RequestInterface $request, \Closure $next): ResponseInterface
    {
        return $next($request->withHeader('x-trace-id', bin2hex(random_bytes(8))));
    }
}

$client = new Client(requestOptions: ['middleware' => [new TracingMiddleware()]]);
```

A plain callable with the same signature as `handle()` is accepted by the `middleware` option as well.

## The second argument: `$next`

Invoking `$next` executes the remaining middleware and then sends the request. The number of calls determines what the middleware does. One call forwards the request, as `TracingMiddleware` does. Zero calls means that the middleware answers with a response of its own, such as one from a cache. Several calls issue follow-up requests, which is how a custom retry is built.

## The third argument: request options

Every middleware also receives an `Anthropic\RequestOptions` object, formed by merging the client's options with those given on the call. A middleware that needs an option such as `fallbackState` declares an optional third parameter, `?RequestOptions $options = null`. All middleware and all retries of that request share one object, so it should be read and never modified.

The SDK supplies this argument on every call. An existing callable that uses its third parameter for something else has to be rewritten before it is registered.